**"No silent supplement" in the ip-legal cease-desist skill**

"No silent supplement" is a rule in the cease-desist skill of Anthropic's ip-legal plugin (claude-for-legal repository). It applies when a configured research tool returns few or no results for an authority that the cease-and-desist draft needs. Claude is told to report what was found and stop, and not to backfill from web search or model knowledge without asking. It then presents four options: broaden the query, try a different tool, accept web search with tags, or leave the placeholder. The user decides.